An e-commerce team is building an internal dashboard where staff set up autonomous agents for catalog cleanup. The form has a model dropdown, and the developer wants it to contain only valid choices.

In Claude Managed Agents (beta), the model is part of the agent definition, alongside the system prompt, tools, MCP servers and skills. The dropdown can offer these supported models:

- **Fable:** `claude-fable-5-2`, `claude-fable-5-1`, `claude-fable-5`
- **Mythos:** `claude-mythos-5-2`, `claude-mythos-5-1`, `claude-mythos-5`, `claude-mythos-preview`
- **Opus:** `claude-opus-5-6`, `claude-opus-5-5`, `claude-opus-5`, `claude-opus-4-8`, `claude-opus-4-7`, `claude-opus-4-6`, `claude-opus-4-5-20251101`
- **Sonnet:** `claude-sonnet-5-6`, `claude-sonnet-5-5`, `claude-sonnet-5`, `claude-sonnet-4-6`
- **Haiku:** `claude-haiku-5-5`, `claude-haiku-4-5-20251001`

That makes twenty identifiers. Two of them end in a date, `claude-opus-4-5-20251101` and `claude-haiku-4-5-20251001`, so the form should store those strings in full.